**Structured outputs on Claude 5.5 and earlier: scope and response behavior**

Structured outputs constrain Claude's text to a JSON schema. The feature has two forms: JSON outputs, where the response itself follows a schema, and strict tool use, where a tool marked `strict: true` receives inputs that follow its schema. Claude Mythos Preview and every model with a version number of 5.5 or lower form one group for this feature. Claude Haiku 5.5 and Claude Fable 5.2 are two members. The group differs from later models in four areas: responses, schema rules, complexity limits and schema caching.

Availability is broad. Structured outputs are stable on the Claude API, Amazon Bedrock, Amazon Bedrock (bedrock-runtime), Claude Platform on AWS, Microsoft Foundry, and Claude Models on Google Cloud in both its Anthropic managed and Google managed forms.

Four response differences matter to client code that calls a model in this group:

1. The stop reason, which is the value in `stop_reason` that says why a response ended, is never `schema_enforcement_failed`.
2. A string value from an `enum` or `const` can come back with capitalization that differs from the schema. The change usually falls on the first letter of a word that follows a space.
3. An optional property that the schema lists ahead of a required one can be skipped, even when the input holds a value for it.
4. A streamed structured output arrives in smaller pieces than it does on later models.

The second and third differences are silent. A value such as `"Conversation Topic 3"` returned for an enum entry of `"Conversation topic 3"` produces no error and no special `stop_reason`, and a request that skips an optional property still succeeds. Code that targets Claude 5.5 or earlier therefore can't detect either case from the outcome of the request alone.